**Wiring up your own mute and camera buttons**

A custom Zoom Video SDK interface supplies its own buttons, and each one checks the current state before acting. For the microphone, `stream.isAudioMuted()` decides between `unmuteAudio()` and `muteAudio()`. For the camera, `stream.isCapturingVideo()` decides between stopping and starting, and a restart is followed by a render call so that the local picture is drawn again:

```javascript
const stream = client.getMediaStream();

if (stream.isAudioMuted()) {
  await stream.unmuteAudio();
} else {
  await stream.muteAudio();
}

if (stream.isCapturingVideo()) {
  await stream.stopVideo();
} else {
  await stream.startVideo();
  await stream.renderVideo(myCanvas, myUserId, 1280, 720, 0, 0, 3);
}
```

The custom video guide in the partner-built Zoom plugin for Claude wraps these as `toggleMute` and `toggleVideo`.